`client.Beta.Messages.ToolRunner(...)` creates a tool runner in the C# SDK for the Claude API. This beta helper sends requests, runs the tools Claude calls and manages conversation state. It takes a `MessageCreateParams` object, a collection of tools and a `maxIterations` value that bounds the loop. `await foreach` yields each response message. Below, `getWeatherTool` is a tool defined earlier.

```csharp
var runner = client.Beta.Messages.ToolRunner(
    new MessageCreateParams
    {
        Model = Model.ClaudeOpus5_6,
        MaxTokens = 1024,
        Messages = [new BetaUserMessageParam { Content = "What's the weather in San Francisco?" }],
    },
    [getWeatherTool],
    maxIterations: 10
);

await foreach (var message in runner)
{
    // Read each response here.
}
```